**A failed query does not mean the record type is absent**

"Not checked" and "absent" are different results during ERP setup for a plant. A record type whose query ended in a SuiteScript error gets the first label and never the second, and the error is passed on along with the failing query. Only a short list of record types is examined at all, each marked present or absent with its custom fields noted. The whole metadata catalogue is left alone, since a real account's catalogue exceeds 100k characters and holds hundreds of custom record types. These are instructions to Claude in the `onboarding` skill of Claude for Manufacturing.